Hollis, a retired teacher, likes to know in advance whether software can change itself without him downloading anything. He keeps a notebook of programs that do, and he wants to know whether Anthropic's software belongs on the list.

Anthropic addressed this in its Consumer Terms of Service. The update that took effect on April 15, 2024 clarified the terms about software updates, including that Anthropic may offer automatic updates to its software. The stated purpose was to ensure that users have access to the latest version.

For his notebook, Hollis can write that automatic updates may be offered under those terms. The wording is "may offer", so it describes something Anthropic is permitted to do. The complete language on software updates is in the Consumer Terms of Service, which Anthropic encourages users to read in full.